**Intended users of the Datarails FinanceOS connector**

Datarails FinanceOS, a connector on Claude's plugin marketplace that gives Claude access to a company's consolidated financial data, names its audience in its listing. It is described as "Built for FP&A teams, controllers, and CFOs who want their numbers at their fingertips." FP&A stands for financial planning and analysis, and CFO for chief financial officer, so all three groups named are finance roles within a company.